The `model` field of a Claude API request determines which prompt cache the request can read, because caches are model-scoped. Prompt caching reuses the leading part of a prompt, called the prefix, across requests. When `model` changes partway through a conversation, the entire cache is invalidated, including the cached tools, system prompt and message history. For caching purposes, an application should pick one model for a conversation and keep it until the conversation ends.